Noor leads a mobile app team and is drafting guidelines for the Claude Code slash commands her developers share. Someone asks why they would ever list a command's tools, given that the setting is optional and permissions come from the conversation by default.

The frontmatter reference in the plugin-dev plugin gives three reasons for setting `allowed-tools`. The first is security, meaning the command is restricted to safe operations:

```yaml
allowed-tools: Read, Grep  # Read-only command
```

The second is clarity, where the field documents which tools the command requires:

```yaml
allowed-tools: Bash(git:*), Read
```

The third is Bash execution, which enables bash command output in the command:

```yaml
allowed-tools: Bash(git status:*), Bash(git diff:*)
```

Noor can ask each developer which of the three applies before they add the field.